User preferences, the beta Compliance API endpoint that reports members' saved instructions, began leaving out those instructions for some members on January 5, 2027. Those affected are some of the members who were part of a domain claim or who started moving data from their personal account into an organization. For them the endpoint shows no instructions, and saving new instructions later doesn't change that.